**Authenticated lines present, result still not a pass**

The log of a Claude Enterprise MCP tunnel client can show `relay authenticated` lines with your route names and still miss the expected verification output. A passing result also requires one string to be absent. Whether the stack runs on Helm or on Docker Compose, the log filter below prints both kinds of line, and a single match for the second pattern, `at capacity`, means the output differs from a pass.

```bash
grep -E "relay authenticated|at capacity"
```